**Agent endpoints in Anthropic's beta API**

The agent endpoints listed in Anthropic's beta API reference sit under `/anthropic/v1/agents`. Create Agent and List Agents use the collection path. Get Agent and Update Agent use the path of a single agent. Archive Agent and List Agent Versions add the `/archive` and `/versions` suffixes to that path.

```
POST /anthropic/v1/agents                      Create Agent
GET  /anthropic/v1/agents                      List Agents
GET  /anthropic/v1/agents/{agent_id}           Get Agent
POST /anthropic/v1/agents/{agent_id}           Update Agent
POST /anthropic/v1/agents/{agent_id}/archive   Archive Agent
GET  /anthropic/v1/agents/{agent_id}/versions  List Agent Versions
```